# Planning memo: memory work for five services in five languages

Five internal services will adopt Claude's memory tool, which has the application store files that Claude reads and writes under `/memories`. The amount of code each team writes depends on what its SDK supplies.

| Service | SDK support | Team writes |
|---|---|---|
| TypeScript, local disk | `BetaLocalFilesystemMemoryTool` | No handler |
| C#, cloud storage | subclass `BetaAbstractMemoryTool` | Storage logic |
| Java, database | implement `BetaMemoryToolHandler` | Storage logic |
| PHP | generic `BetaRunnableTool` around a closure | Handler closure |
| Go | no memory helper | Handler and tool-use loop |

**Lightest.** The ready-made filesystem implementation exists in TypeScript and Python only. A Python prototype would import it from `anthropic.tools` and construct it as `BetaLocalFilesystemMemoryTool(base_path="./memory")`. Should the TypeScript service later need a different backend, `betaMemoryTool` is its helper, and Python shares the `BetaAbstractMemoryTool` route with C#.

**Middle.** The C# and Java helpers manage the tool interface and the loop. Those teams pick the backend freely: disk files, a database, cloud storage, or encrypted files all fit.

**Heaviest.** Go, like Ruby, runs the loop in application code. The Go, PHP, and Ruby examples select the operation from the `command` field in the `tool_use` block's `input`, which both teams can copy. Their in-memory stores cannot be copied as they are: each must be replaced with real storage, and none validates paths.

**Every custom handler.** It must cover all memory commands and reject paths outside `/memories`, which prevents path traversal. The PHP and Go estimates should list that validation as its own task.